A fitness studio owner has heard that incorporated vendors may not need a contractor tax form, and he is tempted to cross off every business-sounding name. The year-end 1099 example in the tax-season-organizer skill of Anthropic's Small Business plugin keeps such payees on the list and treats a name only as a hint.

Two sample payees from 2024 show this. Spark Digital Inc., paid USD 6,000, carries the note that "Inc." makes it likely corp-exempt. Apex Web Solutions, paid USD 15,200, carries the weaker note that "Solutions" means it may be a corp. Both remain 1099-NEC candidates, and the summary reports "Corporation exemption review needed: 2 (Apex, Spark)." The exemption is never assumed. The accountant's checklist gets one item for each company, asking the accountant to confirm the corporation exemption.